**Q: We're moving our collector to a new hostname. I'd expect to edit the URL on our Claude telemetry destination and have the saved auth headers carry over. Anything else?**

The header values don't carry over. A telemetry destination stores where the Claude API sends OpenTelemetry spans and how it authenticates there. When you change the host in its **OTLP endpoint URL**, you have to enter the header values again, so have your observability platform's credentials on hand before you start editing in the Claude Console.

Also check whether the destination has a **Traces endpoint URL**. If it does, either update it to the same new host or clear the field. Click **Save** when you're done.